**The egress rule on my Claude Code runner VM already rejects port 53. Isn't DNS fully handled?**

One more step remains. On a self-hosted runner's Linux VM behind the self-hosted Agent Proxy (public beta), you also turn off the kernel's own DNS lookups:

```bash
echo 'create dns_resolver * * /bin/false' | sudo install -D -m 644 /dev/stdin /etc/request-key.d/dns_resolver.conf
```

The command creates `/etc/request-key.d/dns_resolver.conf`. It has a side effect to plan for: SMB DFS links and NFS referrals stop resolving host names on that VM. As with the runner's other kernel settings, put this one in the VM image or reboot before you start the runner. The egress check script verifies it.